Making a presentation involves changing slides as well as producing them. A person working in PowerPoint who needs the content on a slide revised can turn to the same tool that generates new slides from a description. That tool is Claude for PowerPoint, sometimes written as Claude in PowerPoint, and it handles both tasks, generating and editing, from within the app.